**Test plan for a Security posture to OCSF converter (Python)**

Suppose your team has written `to_ocsf(activity, stored_at_ms)`, which turns a Compliance API Security posture activity into an Open Cybersecurity Schema Framework (OCSF) 1.6.0 event. These tests cover the rules of Anthropic's mapping that are easy to get wrong. `make_activity` is your own helper that builds an `org_security_control_attestation_updated` activity.

```python
def test_times():
    a = make_activity(created_at="2026-11-12T15:04:32.517908Z")
    e = to_ocsf(a, stored_at_ms=1794495910000)
    assert e["time"] == 1794495872517
    assert e["metadata"]["original_time"] == a["created_at"]
    assert e["metadata"]["logged_time"] == 1794495910000

def test_actions():
    cases = {"attested": 1, "changed": 3, "renewed": 3,
             "cleared": 4, "lapsed": 11, "something_new": 99}
    for action, activity_id in cases.items():
        e = to_ocsf(make_activity(action=action), 0)
        assert e["activity_id"] == activity_id
        assert e["type_uid"] == e["class_uid"] * 100 + activity_id
        assert e["severity_id"] == 1
```

**Times.** `created_at` is an RFC 3339 string. It becomes `time` in milliseconds since the Unix epoch, truncated to a whole number, so `.517908` must give `517` and not a rounded `518`. The untouched string goes to `metadata.original_time`. `metadata.logged_time` records when you stored the activity (`stored_at`), also in epoch milliseconds.

**Actions.** The IDs mean Create (`1`), Update (`3`), Delete (`4`), Deactivate (`11`) and Other (`99`). For Other, add an assertion that `activity_name` equals the `action` value.

**Severity.** Every event carries `severity_id` `1` (Informational). Alert priority is set in the detection rule that raises the alert.

**Constants.** Assert `metadata.version` is `1.6.0`, `metadata.product.vendor_name` is `Anthropic` and `metadata.product.name` is `Compliance API`.

**Gaps and extras.** Set a field to `null`, or remove it, and assert that its OCSF attribute is missing. Add an unrecognized field and assert that it appears in `unmapped` under its Activity Feed name.